**My SDK v2 MCP server runs on both HTTP and stdio. Am I right that a tool handler gets no auth info on stdio? And where does it show up on HTTP?**

You are right. In v2 of the MCP TypeScript SDK, tool handlers read the verified `AuthInfo` as `ctx.http?.authInfo`, where `ctx` is the handler's context argument, and that value is undefined on stdio. `AuthInfo` is the object your token verifier returns, with fields such as `clientId` and `scopes`. Over HTTP it arrives in two places: the tool handlers, through `ctx.http?.authInfo`, and the server factory, which receives it in the form `createMcpHandler(({ authInfo }) => ...)`.